**An old system no one can explain**

The IT head of a manufacturer inherited a core system with no documentation, written by people who had since retired. This is the kind of project PwC's legacy and mainframe modernization practice often receives at the last minute, according to its lead, partner Ussama Baggili, in Anthropic's customer Q&A. He cited clients running AS400, ERP systems for supply chain, and healthcare TPA systems, where documentation is missing or nobody can read the code anymore. The condition is code access. Baggili said that if the client gives PwC access to its code, the team uses Claude Code to run the analysis and quickly give a point of view in a deliverable-worthy package. As he tells clients, "You're going to have documentation now."